A community organizer has drafted a proposal for a neighborhood garden and wants feedback she can go through point by point, accepting some changes, turning others down and adding her own notes. The playground plugin in Anthropic's claude-plugins-official GitHub repository has a template for this case. A playground is a self-contained HTML file with interactive controls, a live preview and a generated prompt that the user copies back into Claude. The plugin's document-critique template, at `plugins/playground/skills/playground/templates/document-critique.md`, is meant for playgrounds that help review and critique documents: SKILL.md files, READMEs, specs, proposals, or any text that needs structured feedback with an approve/reject/comment workflow. Her proposal is one of the named types. To enable the playground skill, she adds the plugin to her Claude Code configuration.